# The Workspace object returned by Update Workspace

The Claude API changes a workspace's settings through Update Workspace, `POST /v1/organizations/workspaces/{workspace_id}`. A successful call answers with HTTP 200 and a Workspace object. Anthropic's example response has eleven top-level fields:

```json
{
  "id": "wrkspc_01AbCdEfGhJkLmNpQrStUvWx",
  "archived_at": "2024-11-01T23:59:27.427722Z",
  "compartment_id": "f8a7b6c5-4d3e-4f1a-8b9c-0d1e2f3a4b5c",
  "created_at": "2024-10-30T23:58:27.427722Z",
  "data_residency": {
    "allowed_inference_geos": "unrestricted",
    "default_inference_geo": "global",
    "workspace_geo": "us"
  },
  "display_color": "#6C5BB9",
  "external_key_id": "ekey_01SDCCSbTxrXDpWc1phhtcfK",
  "name": "Workspace Name",
  "tags": {
    "env": "prod",
    "team": "platform"
  },
  "type": "workspace",
  "user_profile_id": "uprof_01SDCCSbTxrXDpWc1phhtcfK"
}
```

Six of these names also exist as request body parameters: `data_residency`, `display_color`, `external_key_id`, `name`, `tags` and `user_profile_id`. The other five, `id`, `archived_at`, `compartment_id`, `created_at` and `type`, are not among the parameters that the update accepts.

The `type` field holds the string `"workspace"`. Three identifiers in the example open with a prefix that shows what they refer to. The workspace's own `id` begins with `wrkspc_`. The `external_key_id`, which names a customer-managed encryption key (CMEK) configuration, begins with `ekey_`. The `user_profile_id`, which names the user profile attached to the workspace, begins with `uprof_`. One exception matters for keys: on Claude Platform on AWS, the `external_key_id` value for an AWS KMS key is the key's ARN.

A fourth identifier follows a different pattern. The `compartment_id` has no prefix and is written as a UUID-style string of hyphen-separated hexadecimal groups. Both time fields, `created_at` and `archived_at`, are strings rather than numbers, with six fractional digits after the seconds and a trailing `Z`, as in `"2024-10-30T23:58:27.427722Z"`.